Volunteers at an animal shelter use their Claude accounts to enter the shift-roster app, and its developer wants the server to get up-to-date ID tokens weeks later without asking anyone to log in again. So far, every login has been a one-time event that leaves nothing lasting behind.

Signing in with Claude, a beta feature of Claude Platform, handles this through offline access, which lets an app keep its access. When a volunteer signs in and approves offline access, Anthropic makes a sign-in connection: the record of a lasting link between the roster app and that volunteer's Claude account. With it, the app gets new ID tokens without another sign-in. A sign-in that lacks offline access makes no connection, so the developer needs each volunteer to approve offline access when signing in. Endpoints, parameters and behavior can change during the beta.